A reporting specialist is building the management pack and needs to reserve space for the page that explains account movements. He asks which columns Claude's table will contain.

The variance-commentary skill in the month-end-closer plugin of Anthropic's anthropics/financial-services repository defines the layout for each flagged line:

| Column | Content |
|---|---|
| **Line** | Account or caption |
| **Current / Prior / Budget** | The three values |
| **Δ vs prior** and **Δ vs budget** | Amount and % |
| **Driver** | One sentence explaining the movement from underlying activity |

The Δ symbol denotes the change. Both deltas appear as an amount and as a percentage, so a reader sees how far the line moved from the prior period and from budget. The Driver must not be a restatement of the number. He sizes the page for three values, two deltas and one sentence per line.